Priya leads quality assurance for a small team that builds a booking app. Her team keeps its testing work in the Qase Test Management Platform, and she has started using Claude during the day. She wants to know whether the two can be connected, so that her testing work is reachable from Claude.

The Claude marketplace has a plugin for this, named Qase Test Management. Its listing describes it as a "Comprehensive integration with the Qase Test Management Platform." That phrase is the listing's own description of the plugin, and it names the same platform that Priya's team already uses.

To get it, Priya opens the listing at claude.com/marketplace/plugins/qase-test-management and selects the "Add to Claude" link, which opens in a new tab. The same page lists the plugin's tools, so she can read them before adding it.